**Which wiki or docs tool does the Engineering plugin in anthropics/knowledge-work-plugins hook up to out of the box?**

Notion. The plugin groups such tools under a category named Knowledge base, referenced in its files by the placeholder `~~knowledge base`, and Notion is the MCP server (connector) included for it. Three other products are listed as options in the plugin's CONNECTORS.md: Confluence, Guru and Coda. Confluence shows up twice in that file's table. It is an "other option" for Knowledge base, and it is also named in the Atlassian (Jira/Confluence) server included under Project tracker. For the Knowledge base row itself, Notion is the only included server.